**Prompt-based JSON techniques alongside structured outputs**

Prompt-based JSON techniques get JSON from Claude through instructions and parsing: extracting an object from the reply with code, asking for each item in tags, or ending generation with a stop sequence. Current Claude models also offer structured outputs (`output_config.format`), which guarantee a match to a JSON schema, yet the prompting approach keeps two uses. It helps when you want free-form reasoning around the JSON, and when you are working with prompts alone. One such technique, assistant-message prefill, is limited to the legacy Claude Haiku 4.5.